# One Messages API, several cloud platforms

The beta Create a Message endpoint of the Messages API generates the next message in a conversation from a list of input messages. Besides the direct Claude API, Anthropic gives sample curl requests for cloud platforms that include Claude Platform on AWS, Google Cloud (Anthropic managed), Microsoft Foundry and Google Cloud (Google managed). The samples differ in URL and authentication. Google-managed Google Cloud also differs in where the model and the API version are specified.

Little changes inside the JSON body. Across those four platforms the sample sets `"max_tokens": 1024`, supplies `messages` with one `user` message, turns streaming off with `"stream": false`, gives `system` as an array of `{"type": "text", "text": ...}` blocks, sets `"thinking": {"type": "adaptive"}`, and lists `tools`, each with a `name` and a JSON Schema `input_schema`. Only `model` and `anthropic_version` on Google-managed Google Cloud depart from this pattern.

Addresses vary much more. On Microsoft Foundry the name of the Foundry resource forms the start of the hostname: `https://$ANTHROPIC_FOUNDRY_RESOURCE.services.ai.azure.com/anthropic/v1/messages`.

AWS needs particular care, because Claude Platform on AWS and Amazon Bedrock are two distinct routes with their own endpoints and model IDs. Both sign requests with SigV4, the AWS signing scheme, which includes a service name.

| | Claude Platform on AWS | Amazon Bedrock |
|---|---|---|
| Host and SigV4 service name | `aws-external-anthropic` | `bedrock-mantle` |
| Path | `/v1/messages` | `/anthropic/v1/messages` |
| Model ID | `claude-opus-5-5` | `anthropic.claude-opus-5-5` |